Which Sonnet should a comic-book plotting tool standardize on? Writers keep one thread open per story arc, and the developer wants finished issues collapsed into a recap while Claude's reasoning about the current issue carries forward. Studios will run the tool on different clouds.

The relevant feature is compaction and preserved thinking, in beta on the Messages API. With it, the API writes the recap, and thinking blocks in turns kept after the recap can stay valid.

Claude Sonnet 5.5 is supported on every listed platform. Claude Sonnet 5.6 has exactly one gap, Amazon Bedrock. It is listed on the Claude API, Claude Models on Google Cloud (Google managed), Claude Platform on AWS and both Microsoft Foundry options (hosted on Anthropic and hosted on Azure). Only a studio on Amazon Bedrock forces the choice of Claude Sonnet 5.5. Either model needs the `compact-2026-09-04` beta header.